Owen tests an internal help desk bot by checking whether each reply matches the reference text exactly. Good replies fail because they use other words, and he no longer trusts the score.

An LLM judge, a model that grades another model's answers, addresses this. In the end-to-end evaluation of the Claude Cookbook guide "Retrieval augmented generation" (July 2, 2024), Claude 3.5 Sonnet acted as judge and graded on substance instead of wording. An answer phrased differently from the Correct Answer passed, and so did one that added detail without contradicting it. An answer failed when it omitted a critical piece of information or contradicted the Correct Answer. One that skipped installing and configuring the AWS CLI in the Bedrock setup steps was marked incorrect.

Owen can replace his string comparison with a judge call that applies those same pass and fail rules.